**Claude Tag**

Claude Tag brings Claude into a team's Slack workspace. A user tags Claude in a channel or a thread, and Claude carries out the task there. It works from two things: the Slack conversation and the tools that the admin has connected. Claude Tag is one of the places beyond the chat window where the same Claude is available.